A data science student named Oluwaseun has a MacBook at home and a Linux workstation in the lab, and he wants the same command-line coding assistant on both. On his first attempt the terminal seemed to sit idle after he pressed Enter, so he cancelled it, assuming that something had frozen.

The Claude Code native install, which is the recommended method, uses one command on macOS, Linux, and WSL:

```bash
curl -fsSL https://claude.ai/install.sh | bash
```

The quiet terminal was expected: this install command displays no progress while Claude Code downloads. Oluwaseun should let it run until the installer finishes, then open a new terminal window and run `claude --version`, which prints a version number when the installation works. The same line serves both of his machines.